**What numbers should I gather before asking for more capacity on Claude Platform on AWS? I have daily token totals.**

Daily totals won't do. The **Request higher limits** form in the Claude Console wants peak **Input** and **Output** tokens per minute, and rough estimates are acceptable. Exclude cache-read tokens from **Input**, since for most models they don't count toward input-token limits. Those peaks apply to every model you select.

You also choose the models, give expected monthly spend as a whole number of US dollars, and supply one contact email. The free-text field, **What are you building, and why do you need higher limits?**, takes your use case and reason. Put different per-model numbers there, along with any need for a higher tier or spend cap.